Study Design and Study Population are Sections 4 and 5 of `FDA-Clinical-Protocol-Template.md`, the protocol template in the clinical-trial-protocol skill of Anthropic's anthropics/healthcare repository. Study Design has four subsections: 4.1 Overall Design, 4.2 Scientific Rationale for Study Design, 4.3 Justification for Dose, and 4.4 End of Study Definition. Study Population has five: 5.1 Inclusion Criteria, 5.2 Exclusion Criteria, 5.3 Lifestyle Considerations, 5.4 Screen Failures, and 5.5 Strategies for Recruitment and Retention.